**Claude's connectors tab: adding GitLab**

The Claude's connectors tab, at Organization settings > Claude Tag > Claude's connectors, is where an admin adds GitLab to Claude Tag. The sequence is to click **Add**, select **GitLab**, paste the access token created in GitLab, and click **Connect**, which saves the connector. The first credential added for a service from this tab turns on in every workspace and channel once it is saved, so any narrower reach should be settled before clicking **Connect**.